A comic-book publisher's lettering agent needs a fresh container for each session, and the Python developer has to decide exactly what to tell that container. In Claude Managed Agents (beta), a per-session self-hosted sandbox gets five variables, each passed with `-e`. Below, `work` is a work item claimed by the Python SDK poller, and the code runs inside an async function:

```python
SANDBOX_ENV = (
    "ANTHROPIC_ENVIRONMENT_ID",
    "ANTHROPIC_WORK_ID",
    "ANTHROPIC_SESSION_ID",
    "ANTHROPIC_WORK_SECRET",
    "ANTHROPIC_BASE_URL",
)
env = os.environ | {
    "ANTHROPIC_WORK_ID": work.id,
    "ANTHROPIC_SESSION_ID": work.data.id,
    "ANTHROPIC_WORK_SECRET": work.secret or "",
}
forward = [arg for name in SANDBOX_ENV for arg in ("-e", name)]
launcher = await asyncio.create_subprocess_exec(
    "docker", "run", "--rm", "--detach", *forward, "your-image", env=env
)
await launcher.wait()
```

`ANTHROPIC_BASE_URL` is forwarded only when it is set on the host. Note that the work ID comes from `work.id` and the session ID from `work.data.id`. Another sandbox launcher can take the place of `docker run`. Whichever launcher is used, the environment key and the API key are never forwarded, because the worker authenticates with the secret.